**When Claude Science's built-in allowlist applies**

If an organization has no network allowlist saved for the standalone Claude Science desktop app, the app's built-in allowlist is the one in effect. The Compliance API represents that state as null: in `current_value` it means this change reset the list, and in `previous_value` it means the list had never been saved or had since been reset. A saved list with zero domains is a separate state, reported as an empty array, so a parser should not treat the two alike. This rule belongs to the `claude_science_network_allowlist_changed` update in `ClaudeOrganizationSettingsUpdated` activities.